**`client.messages.create` with a document and a question (Python SDK)**

`client.messages.create` in the Anthropic Python SDK can carry a citable document and a question about it in one user message. The message's `content` is a list in which the document block comes first and a `text` block with the question follows. The Claude Cookbook citations notebook makes this call with `claude-sonnet-5-5` and a `max_tokens` of 2048.

```python
import anthropic

client = anthropic.Anthropic()
MODEL = "claude-sonnet-5-5"

document = {
    "type": "document",
    "source": {"type": "text", "media_type": "text/plain", "data": "Points expire 12 months after they are earned."},
    "title": "Loyalty Program Details",
    "citations": {"enabled": True},
}
QUESTION = "When do points expire?"

response = client.messages.create(
    model=MODEL,
    max_tokens=2048,
    messages=[{"role": "user", "content": [document, {"type": "text", "text": QUESTION}]}],
)
```